Model-graded judging, in which a model scores the outputs of a Claude API cost eval, carries a cost that other scoring methods avoid: it is itself API spend and needs approval. It is acceptable only when nothing cheaper exists. Three options come ahead of it. Outputs can be diffed against golden answers, scored by a person using a short rubric, or passed through an automated checker that confirms tests pass, JSON validates or required fields are present.